# Design note: the network path from Claude Code to the Claude for Government gateway

**Scope.** Claude Code is in early access in Claude for Government and must reach the gateway address over HTTPS on port 443. Two things on an agency network shape the rollout: a web proxy and TLS inspection.

**With a proxy the agency manages.** The proxy is declared in the `env` block of Claude Code's managed settings, the system-level JSON that administrators deploy to each device. `HTTPS_PROXY` and `HTTP_PROXY` hold the proxy's address, such as `http://proxy.example.corp:8080`. `NO_PROXY` holds the bypass list, which should retain `localhost`, `127.0.0.1`, and `::1`. All three are entered twice, once in uppercase and once in lowercase. The choice follows the device: Claude Code uses the declared proxy from whatever place the device connects, replacing any other proxy setting it has.

**With direct connections.** The three variables are omitted altogether. Other variables in the same block, such as `ANTHROPIC_CUSTOM_HEADERS`, must be empty strings, but that pattern is wrong here. An empty proxy variable turns off a proxy the user would otherwise have used.

**With TLS inspection.** On first connection from a device, Claude Code shows each user the start of a certificate fingerprint to trust. Behind inspection, that fingerprint belongs to the certificate the inspection presents for the gateway's host. The rollout notice therefore lists a second value beside the one from the Anthropic representative, obtained from the team operating the inspection. Any change in the certificate a device sees means its user confirms the new fingerprint and repeats the sign-in. `NODE_EXTRA_CA_CERTS` takes the path to the agency's certificate authority bundle if devices need one, and it is otherwise empty.